**Long chat sessions here, with prompt caching and compaction on. What should I expect once `fallbacks` is added?**

Expect no cache reuse when server-side fallback (Claude API beta) switches models. A prompt cache belongs to one model, so the fallback model doesn't read what the first model cached.

Compaction and context editing do carry over, which means the fallback model's attempt runs with both. There's one exception for compaction: if the summary is declined, it doesn't fall back to another model. Your code should be ready for that outcome even when `fallbacks` is set on the request.